ZipRecruiter is a plugin listed in the Claude marketplace on claude.com. It lets a user search ZipRecruiter jobs and apply to them without leaving Claude. The listing describes the plugin as a way to find remote, part time and full time jobs near the user, so both the search and the application can begin inside a conversation with Claude.